**Event history already shows me every object Anthropic writes or deletes in my bucket, doesn't it?** *I've been checking `AssumeRole` entries for our Enterprise Frontier Safeguards storage and figured that covered everything.*

That check answers a narrower question. For an Amazon S3 bucket used with Enterprise Frontier Safeguards (EFS, in beta on Claude Platform), the `AssumeRole` calls in AWS CloudTrail **Event history** tell you who assumes the IAM roles that your setup created. You view them in `us-east-2`, even for a bucket in another region, and each should come from the Anthropic AWS account named in your setup file. Logging the reads, writes, and deletes of objects in the bucket is an additional step that you set up if you want that record too.